**Why can't captured conversations be masked before a preserved-thinking test? We mask every other log we keep.**

Masking destroys the thing being measured. On models with preserved thinking, such as Claude Haiku 5.5, a `thinking` block's `signature` records the `system` prompt, `tools` and messages that preceded it, and the Claude API's check compares the bytes of the conversation you send against that record. Replacing text in an earlier message is an edit to the history, so the result would reflect your redaction and tell you nothing reliable about your harness. A usable capture is therefore the conversation exactly as end users had it, unredacted. Keep such files out of version control and delete them when the work is finished.